Subtitle files for a film festival need their timings shifted and typos corrected, so a volunteer developer gives Claude a shell tool and a file editing tool. Anthropic designed the schemas for both, so she expects Anthropic to carry out the commands, and she writes no handler. The response stops at a request and the subtitles stay as they were.

On Claude Platform, tools are classed by where the code runs, and the author of the schema does not decide it. `bash` and `text_editor` have Anthropic-defined schemas but are client tools, in the same group as user-defined tools, and they run in the developer's application.

Her program has to notice `stop_reason: "tool_use"`, read each `tool_use` block, perform the command or edit itself, and return a `tool_result`. Server tools such as `web_search` and `code_execution` are the ones Anthropic runs.